**I found how to enroll a Bedrock project in EFS but no "unenroll" command. Is there a separate one?**

A single command does both. For Enterprise Frontier Safeguards (EFS) on Amazon Bedrock, the `--opt-in` flag decides the direction for one end customer's project: `enabled` enrolls it, and `disabled` turns EFS off.

```bash
aws bedrock put-trusted-access-program-project-enrollment \
  --program-identifier anthropic-efs \
  --project-identifier "$PROJECT_ID" \
  --opt-in disabled \
  --region us-east-1
```

Here `PROJECT_ID` is the ID of that customer's Bedrock project. Once EFS is off, requests that still name the project can fail with a 400 error, so switch the customer's traffic to requests without a project before you run it. To enroll a project, run the same command with `--opt-in enabled`.